A contractor who built the notification receiver for a farm-equipment rental app has moved on, and nobody can find the value used to prove that incoming messages really come from Anthropic. The new maintainer fetches the registration again, hoping to read it there, and the field is absent.

That value is the signing secret of an organization webhook endpoint (Claude API, beta, header `webhooks-2026-10-07`). Anthropic creates it together with the endpoint, and it starts with `whsec_`. Only two responses contain `signing_secret`: the one that creates the endpoint and the one that replaces the secret. Listing or getting endpoints never returns it.

The maintainer's way out is to replace the secret through the Admin API and store the new value securely as soon as that response arrives. An Admin API key can do this; other supported credentials need an account with the `admin` role.